# How to prepare a request for Claude Fable 5.2

Work through these steps before sending traffic from an existing tool-using application to Claude Fable 5.2. Each one removes a cause of 400 errors.

1. **Check the organization's retention setting first.** With zero data retention (ZDR) or retention under 30 days, every request to Claude Fable 5.2 fails whatever it contains. Claude Fable 5 and 5.1, Claude Mythos 5/5.1/5.2 and, unless authorized, Claude Opus 5.6 share the requirement. Unless you decide to enable retention, use a model that lacks the requirement, such as `claude-opus-5-5`.

2. **Take out `temperature`, `top_p` and `top_k`.** Claude Fable 5, 5.1 and 5.2 reject all three.

3. **Remove `thinking: {type: "disabled"}`.** Code written for Claude Opus 4.8 or 4.7 may contain it, because those models accept it. Claude Fable 5, 5.1 and 5.2 do not, so omit the `thinking` parameter.

4. **Relax `tool_choice`.** The forcing types `any` and `tool` fail on Claude Fable 5.2 and 5.1, Mythos 5.2 and 5.1, Opus 5.6 and 5.5, and Sonnet 5.6 and 5.5. Send `{type: "auto"}` and name the tool in your prompt, adding `strict: true` so that arguments match the schema. Structured outputs are the alternative.

5. **Update computer use.** Everywhere except Amazon Bedrock, Claude Fable 5.2 and Claude Mythos 5.2 respond to the older tool with `does not support tool types: computer_20251124`. Declare the toolset below, without a beta header, a `name` or a display size, and revise your agent loop for member tool calls.

```json
"tool_choice": {"type": "auto"},
"tools": [{"type": "computer_toolset_20260801"}]
```